With half an hour free between classes, a part-time evening student wants to know whether she can fit in her clinic onboarding. The `/ramp` walkthrough in the legal-clinic plugin from Anthropic's claude-for-legal repository takes about twenty minutes, and she can pause it at any time.

It runs in a fixed order. Part 1 takes 5 minutes and covers clinic context, drawn from the handbook that her professor uploaded at setup. Part 2, also 5 minutes, goes through the commands she will actually use. Part 3 takes 8-10 minutes and consists of practice exercises: a fake intake, a practice draft and a research roadmap. The walkthrough then turns to verification habits.

She starts with `/legal-clinic:ramp`. If her next class begins before she reaches the end, pausing partway is allowed.